**Q: I figured the nda-review skill in Anthropic's commercial-legal plugin ships with built-in thresholds for what counts as an acceptable NDA term. Where do I find them?**

You won't find any in its detailed check reference. That reference lists only the categories to check, such as mutuality, the definition of Confidential Information and carveouts, and it does not hardcode thresholds. The skill sorts NDAs into GREEN (route to signature), YELLOW (a lawyer looks at specific items) or RED (stop and talk to legal first). Which bucket a given check lands in is determined by your own team's positions, recorded here:

```
~/.claude/plugins/config/claude-for-legal/commercial-legal/CLAUDE.md
```